**Upload File on Google Cloud (Anthropic managed)**

On Google Cloud (Anthropic managed), the Claude API's beta Upload File method is served from `claude.googleapis.com`. The project and the workspace ID are both part of the URL path, which uses the location `global` and ends in `/invoke/v1/files`. The bearer token is an access token printed by gcloud.

```bash
curl https://claude.googleapis.com/v1/projects/$ANTHROPIC_GOOGLE_CLOUD_PROJECT/locations/global/workspaces/$ANTHROPIC_GOOGLE_CLOUD_WORKSPACE_ID/invoke/v1/files \
    -H 'Content-Type: multipart/form-data' \
    -H 'anthropic-version: 2026-10-21' \
    -H "Authorization: Bearer $(gcloud auth application-default print-access-token)" \
    -F 'file=@/path/to/file'
```